Halfway through comparing screenshots of rival websites, a designer's Python agent crashes with this message:

```
Fatal error in message reader: Failed to decode JSON: JSON message exceeded maximum buffer size of 1048576 bytes
```

He suspects a corrupt file, but this Claude Agent SDK error signals a buffer overflow. The number 1048576 is the SDK's default buffer size of 1MB, and one message grew larger than that. It tends to appear when an agent handles images or large tool outputs.

The fix is to give `max_buffer_size` in `ClaudeAgentOptions` a higher value. Ten megabytes is written as `10 * 1024 * 1024`:

```python
from claude_agent_sdk import ClaudeAgentOptions

options = ClaudeAgentOptions(
    model="claude-opus-5-5",
    allowed_tools=["WebSearch", "Read"],
    max_buffer_size=10 * 1024 * 1024,  # 10MB
)
```

He passes these options to his `ClaudeSDKClient`, the client that runs his multi-turn session, and keeps watching for buffer errors in case the value needs further adjustment.